Each time a developer asks his AI assistant to send work for review, he first has to gather what changed and which earlier proposals relate to it. He wants that preparation to happen without him. Brex teams solved this with custom Claude Code commands that automatically load relevant context, a practice that Anthropic's October 2025 article calls Context-Aware Commands. One example is Brex's own command for submitting a pull request (PR):

```
/submit-pr
```

Before executing, `/submit-pr` fetches git status, recent changes and related PR information. It is a custom command created at Brex, and commands of this kind became standard practice as Claude Code adoption spread across the company.